**Decision guide: pursuit-plan, expansion-play or meeting-prep**

Humantic AI, Inc. makes the Humantic AI plugin in the Claude marketplace. The plugin offers buyer intelligence for sellers by linking Claude to Humantic AI for account research, people research, buyer signals and personalized email. It adds sales skills, each built for one task. The questions below help in choosing among three of them, as the plugin's listing describes them.

**Is the account a named target that has not been contacted yet?** Choose pursuit-plan. This skill designs the pursuit of one named target account before the first touch. The design covers five points:

- why now
- who has to move
- the way in
- the first three touches
- when to walk away

**Is the account already a customer?** Choose expansion-play, which serves sellers and account managers working on an upsell. It identifies what else the customer should be buying, who to raise it with, and when. A check comes first: the skill makes sure that the current deployment is demonstrably working.

**Is there a specific sales meeting to get ready for?** Choose meeting-prep. It starts from the one outcome that the meeting has to produce and prepares the seller around it. The preparation takes in who will be in the room and how each of them takes information. It also covers what changed at the account and the ask.